A project manager inherits a drug trial folder from a colleague on leave. She wants to know whether the protocol was assembled to the end, without reading thousands of lines.

Two metadata files record this. Step 5 (Concatenate Final Protocol) of the clinical-trial-protocol skill in the anthropics/healthcare GitHub repository updates both of them. In `waypoints/02_protocol_metadata.json`, step 5 is marked complete and the final file path is added, with fields such as these:

```json
"final_protocol_file": "protocol_complete.md",
"step_5_status": "completed"
```

In `waypoints/intervention_metadata.json`, step 5 is also marked complete: `"05-concatenate-protocol"` appears in the `completed_steps` list. By opening these two JSON files, she can see whether the concatenation step recorded its completion, and the first one tells her the name of the assembled document.